A code review bot adjusts how much Claude may reason for each pull request comment, giving more room to hard questions and less to easy ones. Since that logic shipped, the share of input read from the prompt cache has fallen sharply.

On the Claude API, the thinking settings and the effort level are part of the prompt, so changing them changes what is cached. A change to `thinking.type` or `budget_tokens` between requests misses the cache for messages. It can also miss for tools and the system prompt, depending on the model.

The safe planning assumption is that any change to the thinking type, the budget or the top-level effort invalidates the whole cache. The bot's developer should hold these values steady across a review thread. To steer one reply, the developer can add guidance to the latest user message, which keeps the cache.